A browser playground lets visitors try prompts against Claude, and its developer plans an "advanced options" box whose contents would be merged into each request. Some of her own experiments also need a body field that the typed method signature lacks.

For her own experiments, the Anthropic Python SDK provides three request options that send extra or undocumented parameters: `extra_query`, `extra_body`, and `extra_headers`.

```python
from anthropic import Anthropic

client = Anthropic()
message = client.messages.create(
    max_tokens=1024,
    messages=[{"role": "user", "content": "Hello, Claude"}],
    model="claude-opus-5-6",
    extra_body={"my_param": True},  # placeholder name
)
```

The visitor-filled box is a different matter. The `extra_` parameters override documented parameters of the same name, so a visitor could replace values that the app set itself. For security reasons, these options should receive only trusted input data. She keeps the values in her own code and drops the box.